More control and ensured compatibility are the two advantages that the Zoom plugin's deployment guide credits to bundling the Visual C++ runtime DLLs with a Zoom Windows Meeting SDK app. Bundling is not the only permitted approach, though. A developer who prefers not to ship those DLLs can make users install a Microsoft package themselves, namely the Microsoft Visual C++ 2019 Redistributable.